**One argument of my Claude tool should only ever be one of four arithmetic signs. Can I express that in Ruby along with the numeric arguments?**

Yes. The Anthropic Ruby SDK lets you describe a tool's input as a structured data class. The class inherits from `Anthropic::BaseModel`, and each field is declared with `required`, followed by its name and type. For a field restricted to a fixed set of values, use `Anthropic::InputSchema::EnumOf` and list the values in brackets:

```ruby
class CalculatorInput < Anthropic::BaseModel
  required :lhs, Float
  required :rhs, Float
  required :operator, Anthropic::InputSchema::EnumOf[:+, :-, :*, :/]
end
```

Here `lhs` and `rhs` are floats, and `operator` is limited to `:+`, `:-`, `:*` and `:/`.